A furniture retailer generates alt text for catalog items with a bulk Claude job. The developer pairs the list of products with the list of answers by position, and the live site now describes a sofa as an oak bookshelf.

The Message Batches API doesn't promise ordering. Results can come back in any order, which might differ from the order of requests at creation, so even a two-request batch can return the second result first. The dependable link is `custom_id`, the unique identifier set on each request and repeated in its result. Always match on it.

A product code such as `sofa-1042` makes a convenient value, since a `custom_id` takes 1 to 64 alphanumeric characters, hyphens and underscores. With the Python SDK:

```python
by_id = {}
for result in client.messages.batches.results(batch_id):
    by_id[result.custom_id] = result.result
```

Each product then looks up its own result by code.